`get_normalized_expression` and `get_accessibility_estimates` are the two MultiVI methods used for imputing a missing modality in the scvi-tools skill of Anthropic's bio-research plugin. Called with `modality="rna"`, the first imputes RNA expression for cells that have only ATAC data, which is useful when integrating with ATAC-only datasets. The second imputes accessibility for cells that have only RNA data.

```python
imputed_rna = model.get_normalized_expression(
    modality="rna"
)
imputed_atac = model.get_accessibility_estimates()
```